Imagine a conversation on Claude Platform that already contains several PDFs, and the web fetch tool is asked for one more. If adding it would take the request over the PDF page or size limits, the fetch fails. Material outside the text, HTML and PDF formats can fail similarly when it won't fit the remaining context window, a check skipped for dynamic filtering fetches (those where Claude's code filters the content). The error code for both outcomes is `content_too_large`.